Folder paths and a user name are among the details that leave the device with each request of a Claude tab session in **Manual** mode. They go to the inference provider as a description of the session. Where the provider is Claude Models on Google Cloud (Anthropic managed), a service billed through Google Cloud but run by Anthropic, Anthropic receives users' conversations. The session description belongs to the review of shell commands in Manual mode, which Claude Desktop requests starting with version 19.39161.1.